AI Fluency for Small Businesses on Claude Academy lists its final quiz with a duration of 5 minutes. In that listed time a learner works through 7 questions on the 4D Framework and its loops, on their application to research, business data and everyday workflows, and on AI use policies. Passing takes a score of 80% or higher.